Tomás has spent years writing code editor plugins, and his manager has asked him to explain why the team should adopt a shared standard for connecting AI applications to company systems. He wants a comparison his colleagues already understand.

The Language Server Protocol is the right one, because the Model Context Protocol (MCP) takes some inspiration from it. The Language Server Protocol standardizes how support for programming languages gets added across a whole ecosystem of development tools. MCP does something similar in a different area: it standardizes how additional context and tools are integrated into the ecosystem of AI applications. Tomás can present the parallel directly, with languages and development tools on one side and context, tools and AI applications on the other. He should describe it as partial inspiration, since MCP is its own protocol.